**Get Work Item on Claude Models on Google Cloud (Anthropic managed)**

Get Work Item, the beta endpoint that returns one unit of work from a self-hosted environment, is reached through `claude.googleapis.com` on Claude Models on Google Cloud (Anthropic managed). The URL names the project, the `global` location and the workspace before `/invoke/v1/environments/...`. Its bearer token comes from `gcloud`, not from a Claude API key.

```bash
curl https://claude.googleapis.com/v1/projects/$ANTHROPIC_GOOGLE_CLOUD_PROJECT/locations/global/workspaces/$ANTHROPIC_GOOGLE_CLOUD_WORKSPACE_ID/invoke/v1/environments/$ENVIRONMENT_ID/work/$WORK_ID \
    -H 'anthropic-version: 2026-10-21' \
    -H 'anthropic-beta: managed-agents-2026-04-01' \
    -H "Authorization: Bearer $(gcloud auth application-default print-access-token)"
```